A newly signed data processing agreement (DPA) with an analytics vendor need not contradict a privacy policy that reads "we may share data with service providers," since that wording neither names nor rules out the vendor. Where the company keeps a named subprocessor list, the vendor is worth adding to it. This hypothetical case is how the privacy-legal plugin's policy-monitor skill, published in the GitHub repository anthropics/claude-for-legal, illustrates the category it calls an ADVISABLE update.